**Q: My bot built on the Zoom Meeting SDK for Linux has to log in as a Zoom user before it can join a meeting, doesn't it?**

No. The Linux guide in the Zoom plugin for Claude shows a join without login. Set `userType` on the `JoinParam` to `SDK_UT_WITHOUT_LOGIN`, then fill the `JoinParam4WithoutLogin` struct found at `joinParam.param.withoutloginuserJoin`. The example sets `meetingNumber` (converted from a string with `std::stoull`), `userName`, `psw` (the meeting password), `isVideoOff` and `isAudioOff`. In the guide's workflow, the SDK still authenticates with a JWT before this step.

```cpp
JoinParam joinParam;
joinParam.userType = SDK_UT_WITHOUT_LOGIN;

JoinParam4WithoutLogin& params = joinParam.param.withoutloginuserJoin;
params.meetingNumber = std::stoull(meeting_number);
params.userName = "BotUser";
params.psw = meeting_password.c_str();
params.isVideoOff = false;
params.isAudioOff = false;

m_pMeetingService->Join(joinParam);
```